Setting the project root to `/app` explicitly was the patch for a missing environment variable in anthropics/riv2025-long-horizon-coding-agent-demo, an archived repository built for the AWS re:Invent 2025 demo. The subprocess had been running without the variable, and `bedrock_entrypoint.py` received this line:

```python
env['PROJECT_ROOT'] = '/app'
```

The deeper repair remained outstanding according to LEARNINGS.md: `claude_code.py` should behave this way by default instead of depending on the entrypoint script to define `PROJECT_ROOT`.